"Shallower thinking fails wherever the margin is thin" is the short explanation for how reduced effort affects eval results in a cost-reduction search for a Claude-powered app. Lowering Claude's effort does not doom one particular group of cases. Any case that passes only narrowly is exposed, and which of those cases actually fail shifts between runs. The phrase summarizes behavior measured on representative benchmark evals, not a guarantee about one Claude model version. Its practical consequence is that effort cuts are judged on aggregate results over multiple runs.